**A relay that should hold as little as possible**

Tomás maintains a small Node service that passes Claude's output straight on to a browser. The service never looks at the finished answer, and he wants it to use less memory for each open conversation.

For this case the Anthropic TypeScript SDK offers `anthropic.messages.create({ stream: true, … })`. It returns an async iterable of the chunks in the stream and uses less memory than `anthropic.messages.stream()`, most notably because it does not accumulate a message object for you. That is also the trade-off: if Tomás later needs the assembled message, `anthropic.messages.stream()` and its `MessageStream` helpers build it for him.

```ts
import Anthropic from '@anthropic-ai/sdk';

const anthropic = new Anthropic();

const stream = await anthropic.messages.create({
  model: 'claude-sonnet-5-6',
  max_tokens: 1024,
  messages: [{ role: 'user', content: 'Describe the water cycle.' }],
  stream: true,
});

for await (const chunk of stream) {
  console.log(chunk);
}
```